**How do I verify auto mode checks are really on? Claude Code, Anthropic-managed Google Cloud.**

The test depends on how Claude Code reaches Claude Models on Google Cloud (Anthropic managed). These checks are the ones that the service performs, by default, on Claude's actions before they run in auto mode.

With a direct connection, you need Claude Code v2.1.319 or later. Then do the following:

1. Send a prompt while in auto mode.
2. Wait until the reply arrives.
3. Run `/status`.
4. Find the **Auto mode server** row. `Enabled` there confirms that the checks are running for the main conversation.

If your traffic passes through a gateway or proxy, a different test applies. Follow the steps in Claude Code's "Debug auto mode checks" guide for that case.